A new Owner at a logistics company on the Enterprise plan assumed that dispatchers could install only approved add-ons in Claude Desktop. He then saw a dispatcher install an extension that nobody had reviewed.

This happened because the desktop extension allowlist, the setting that limits which desktop extensions members can use, is disabled by default. Until an organization Owner switches it on manually, users can access every desktop extension in the registry. The allowlist is available to Owners and Primary Owners of Team and Enterprise plans. To close the gap, he activates it under Organization settings > Connectors > Desktop, which blocks all desktop extensions by default. After that he adds only the extensions that the dispatch team needs.